The fast mode rate limit for Claude Opus 5.6 is the same limit that Claude Opus 5.5 uses, on platforms where both models have fast mode. Requests sent with `speed: "fast"` to either model count against that one limit. Like other fast mode rate limits on the Claude API, it's separate from the standard rate limits.